A nightly job on Claude Platform on AWS that submits a message batch, checks on it and then fetches the output makes three calls but uses only two AWS IAM actions. The submission, `POST /v1/messages/batches`, needs `aws-external-anthropic:CreateBatchInference`. The check (`GET /v1/messages/batches/{id}`) and the fetch (`GET /v1/messages/batches/{id}/results`) both fall under `aws-external-anthropic:GetBatchInference`. One consequence deserves attention when granting wildcards: `Get*` matches that action and therefore opens result downloads as well as metadata.